To have Zoom record a meeting in the cloud, the choice can be made when the meeting is created through Zoom's REST API. The request is `POST https://api.zoom.us/v2/users/{userId}/meetings`, authenticated with a bearer access token, and its JSON body includes this fragment alongside the topic, type and start time:

```json
"settings": {
  "auto_recording": "cloud"
}
```

That is the method shown in the Meeting SDK Bot (Linux) guide of the partner-built Zoom plugin in anthropics/knowledge-work-plugins, for bots that use Zoom-managed recording instead of raw media capture.